The "Anthropic verified" mark appears on a Claude marketplace plugin credited to the maker system operator. According to the listing, the tool handles statements from banks, cards and brokerages, producing spreadsheets from them and checking that each adds up. The plugin bearing that mark and that maker credit is Basic Money, found at claude.com/marketplace/plugins/basic-money.